**Empty folder on an automatically copied project**

**Empty folder** in a project's **Folder** dialog means the automatic copy of earlier third-party sessions, run on Claude Desktop on 3P before 5.11492.0, didn't keep the original folder. To fix it:

1. On the project's page, click **Add** next to **Folder**, then **Choose a different folder** (select **Choose a folder** first if shown), and pick the original folder.
2. Click the **Folder** row, expand both folders, and click the **x** on the empty one.

New tasks use the original folder. Copied sessions still use the empty one, so start a new task.